`804820989669` and `915198916910` are both Anthropic AWS accounts, with different jobs. The first assumes the IAM roles that Anthropic uses to work in Amazon S3 and AWS KMS for Enterprise Frontier Safeguards (EFS, in beta) customer-owned storage. The second calls a workspace's customer-managed encryption key in AWS KMS. When you add an exception to a resource control policy (RCP) that denies outside principals, include `915198916910` as well if a Claude Platform workspace uses such a key and the deny statement covers AWS KMS actions.